**Q: Plan vs. Accept edits in Claude Code for VS Code: what's the difference?**

They put your approval in different places. With the **Plan** permission mode, Claude describes what it intends to do and then waits for your approval before making changes. With **Accept edits**, Claude edits most files in your workspace without asking you first. Note the word "most": Accept edits doesn't cover every file.

Plan suits a task where you want to agree on the approach up front. Accept edits suits work where you're content to read the changes afterward. Both are selected the same way in the Claude Code VS Code extension: click the current mode's name at the bottom of the prompt box and choose the mode.